**Enum cases or strings for message roles in PHP?**

*Our style guide says to prefer enums. Does that still hold for the Claude PHP SDK after the 2026-10-21 upgrade?*

Make an exception for message roles and write strings such as `'user'`. In the PHP SDK for API version `2026-10-21`, `withRole()` accepts only the string, and passing a `Role` case makes PHP throw a `TypeError`. Arrays are more lenient at runtime: a message array with a `Role` case under `'role'` still works, but PHPStan reports it. Each role now has its own class, so `withRole()` isn't the way to switch roles either. To turn a user message into an assistant message, build an `AssistantMessageParam`.